To keep frontend and backend in agreement about the API, Canopy's specification forbids either side from defining its own types. Backend Lambda handlers validate by importing from `@canopy/shared` instead of duplicating types, and the frontend's API client takes its typing from `shared/endpoints.ts` instead of improvising. Both rules depend on a contract in the `shared/` directory that is written before anything else and never allowed to drift. The Canopy build plan, `prompts/canopy/BUILD_PLAN.md` in Anthropic's archived re:Invent 2025 demo repository, treats that contract as the foundation of the app.